After Anthropic launched Skills, two of the biggest questions it heard from customers were how skills work together with the Model Context Protocol (MCP) and when to choose one over the other. Its answer breaks down how the two relate, describes how to combine them into agents that follow a team's workflows and produce consistent outputs, and walks through real-world examples. That answer is the article "Extending Claude's capabilities with skills and MCP servers," which carries the date December 19, 2025.